**An older Python environment and a new Atlas key**

Suppose you have just created a model API key in MongoDB Atlas and plan to use it from a Python environment set up some time ago. Check which release of Voyage AI's library that environment has, because Atlas keys need 0.3.7 at minimum. Voyage AI is the third-party embeddings provider described in Claude Platform's embeddings guide, and its official Python package is named `voyageai`. The installation command for it is:

```bash
pip install -U voyageai
```